Strict tool use (`strict: true` on a Claude API tool definition) has qualified eligibility for zero data retention (ZDR), and restrictions apply to Covered Models. Your prompts are not stored, and neither are Claude's outputs. The JSON schema is the only thing cached, and it is kept for up to 24 hours since its last use.